A procurement manager at a pump manufacturer passed over the recommended supplier for machined housings and picked another. Her finance colleague later asks what was on the table when she decided, and whether anyone had failed to reply.

The selection record kept by the `supplier-quote-request` skill in Claude for Manufacturing answers both questions. According to the plugin's `approval-gates.md` file, the record carries who decided, when, the bids that were on screen, the suppliers who had not responded, and whether the choice followed the recommendation.

Her departure from the recommendation appears in that last item. The file says a decision against the recommendation is recorded without argument, since the skill recommends and the buyer selects. For the exact structure of the record, the file points to `contracts/supplier-bid.md`, which defines its shape.